A bookkeeper has just taken on a plumbing contractor with two bank accounts, a company card and a vendor list full of outdated entries. He needs to get the transactions flowing in and the month finished. The Intuit Accountant Suite connector, made for firms working on QuickBooks client books in Claude, covers that sequence. He can connect the bank and card accounts, then categorize and match transactions as they arrive. Next he can reconcile each account to its statement, meaning he checks that the books agree with the bank's record, and then close the books. The connector also lets his firm keep every client's chart of accounts (the list of accounts that transactions are sorted into), products, customers and vendors clean and current, which addresses the contractor's stale vendor list.